The Gmail inbox traps guide in Anthropic's Small Business plugin contrasts one-time passwords (OTPs) with payment-detail change emails, the wire-fraud case handled separately in `inbox-manager`. A payment-detail change email is surfaced loudly and undrafted rather than suppressed, because a fraudulent wire request is something the owner must see. An OTP is kept silent, because nobody but the owner should see it. The guide sums this up as "Loud versus silent, both deliberate."